An integration still on a version 4 Claude model can have it run sandboxed code if the model is `claude-opus-4-8`, `claude-opus-4-7`, `claude-opus-4-6`, `claude-opus-4-5-20251101`, `claude-sonnet-4-6` or `claude-haiku-4-5-20251001`. Among version 5 models, the choices are `claude-opus-5`, `claude-opus-5-5`, `claude-opus-5-6`, `claude-sonnet-5`, `claude-sonnet-5-5`, `claude-sonnet-5-6`, `claude-haiku-5-5`, `claude-fable-5`, `claude-fable-5-1`, `claude-fable-5-2`, `claude-mythos-5`, `claude-mythos-5-1` and `claude-mythos-5-2`. The ID `claude-mythos-preview` also qualifies, on the Claude API and Microsoft Foundry. Together these are the supported models of the Claude API code execution tool.